**I called `GET /v1/organizations/spend_limits/effective` and the same person shows up more than once. Duplicate bug?**

That is the intended shape. List Effective Spend Limits, the Claude API endpoint for Claude Enterprise organizations, returns one row per (member, period) pair for which the member resolves a spend limit. Someone who resolves both a daily and a monthly limit therefore gets two rows, each with a different `period` value.

Every row also carries a `source` field, which names the scope the spend limit was inherited from. If you load the results into a table, key them on the member and the `period` together, and read `source` on each row to learn where that period's limit came from.